**Go dev here. Is it `EnvironmentId` or `EnvironmentID` for Claude Tag? We have C#, Java and PHP services too.**

In Go it's `EnvironmentID`, and C# matches Go throughout. For the Claude Tag API (beta, limited to Claude Enterprise organizations), the SDK spellings are:

| JSON name | C# and Go | Java | PHP |
| --- | --- | --- | --- |
| `environment_id` | `EnvironmentID` | `environmentId` | `environmentID` |
| `guest_policy` | `GuestPolicy` | `guestPolicy` | `guestPolicy` |
| `reply_mode` | `ReplyMode` | `replyMode` | `replyMode` |

C# and Go also capitalize the single-word names as `Enabled`, `Instructions` and `Model`, and they call the object that holds them `Settings`. Watch the environment field when moving between Java and PHP, because the two differ only in the case of the final letter.